**Q: What does one of the per-case memos from the legal-clinic `/semester-handoff` skill actually contain, top to bottom?**

The memo template in Anthropic's `/semester-handoff` skill opens with the case ID, practice area, outgoing student, incoming student, supervising attorney and client. Nine sections follow in this order:

1. Where we are
2. Pending deadlines
3. What's been done
4. What's open
5. Client relationship
6. Documents drafted / filed
7. Communications history summary
8. Professor's flags for incoming student
9. First-week priorities for incoming student

At the bottom, the memo records who prepared the handoff (the outgoing student), the date, and the supervising attorney who reviewed it, if review applies under the clinic's supervision model.